**Q: Quick check on the Telegram plugin for Claude Code. Pairing, allowlists and policy each have their own separate command, right?**

No. The Telegram plugin for Claude Code, listed in the Claude plugin marketplace as a Telegram messaging bridge with built-in access control, names one command for all three. Pairing, allowlists and policy are managed through this command:

```
/telegram:access
```

Whether the job at hand concerns pairing, an allowlist or the channel's policy, `/telegram:access` is the command that the plugin's marketplace listing gives for it.